Ingrid's operation for logging translation jobs in the email-agent demo from anthropics/claude-agent-sdk-demos saves its data and reports a line of text, but she wants the updated job list drawn as a panel too.

In the demo's UI State and Components System, an action handler renders a component by listing it in the `components` array of the `ActionResult` it returns. At the end of the TypeScript handler, where `stateId` is `'my_state'`:

```typescript
return {
  success: true,
  message: `Added "${params.name}"`,
  components: [{
    instanceId: `comp_${Date.now()}`,
    componentId: 'my_component',
    stateId
  }]
};
```

Two of these values point at things defined elsewhere. In this example, `componentId` matches the key under which the React component was added to `componentRegistry` in `client/components/custom/ComponentRegistry.ts` (`'my_component': MyComponent`). The `stateId` matches the `id` of the UI state template, the file that defines the data structure (`id: 'my_state'`). The `instanceId` is built from a timestamp. Ingrid checks both matching strings against her own files.